Preserved thinking is the Anthropic documentation page that decides which edits to conversation history are valid on the Claude API. Its authority matters for cost work because the client-side prune recipes, found in the cost guide and in the cookbook, do not account for it. On the question of whether a history edit is valid, the Preserved thinking page governs over those recipes.